**I run IT for our engineering org. I was told Claude Code has no way for a company to control which MCP servers people use. True?**

That information is out of date. Support for an enterprise-managed MCP allowlist and denylist came in Claude Code 2.0.22 on October 17, 2025. MCP is the open standard whose servers extend Claude Code, and these two managed lists cover what an organization permits (the allowlist) and what it blocks (the denylist). Version 2.0.22 carried one other change, aimed at the IDE integration: a toggle to enable or disable thinking. To see whether a machine is on that version or a later one, run `claude --version`.